`idempotentHint` is a boolean MCP tool annotation with a default of false. It indicates that repeated calls to the tool with the same arguments have no additional effect. Tool annotations are provided by a server to help clients understand tool behavior, and the MCP Server Best Practices reference in Anthropic's mcp-builder skill notes that they are hints, not security guarantees. Clients therefore should not rely solely on `idempotentHint` for security-critical decisions.